**Suppose someone captures a properly signed Inference hooks request and sends it to us again an hour later. Wouldn't it still pass?**

Not if your AI security server, the service that returns verdicts for your Claude Enterprise organization, checks the signing time as well. The `webhook-timestamp` header records when the request was signed, in Unix seconds written as a decimal string, and it is part of the signed payload. Refuse the request when that time is over 5 minutes away from your server's clock, whether earlier or later. In Python, with `timestamp` holding the header value inside your verification function:

```python
try:
    signed_at = int(timestamp)
except ValueError:
    return False
if abs(time.time() - signed_at) > 300:
    return False  # replayed, or the clocks disagree
```

A value that isn't an integer is rejected too.